**Five wrong assumptions about local session data in the Compliance API**

Local sessions are conversations that Claude Enterprise users run on their own machines, for example in Claude Code or Cowork in Claude Desktop. Teams new to the Compliance API can expect things from this data that it does not provide.

**"An agent on the laptop does the recording."** Nothing is installed on the device. Anthropic records the conversation server-side as its requests arrive at the Claude API, and collects nothing beyond what the client already sends.

**"The transcript is a log of the machine."** It shows what Claude was asked to do and what it returned. File and network activity surfaces only through tool calls and tool results, so a local file that the session never sent leaves no trace. File contents that do pass through tool calls are text only: other content is replaced by a placeholder in a local session, while a remote (cloud) session omits it. OpenTelemetry logging, the alternative for Cowork and Claude Code, records file paths, and Claude Code can add contents through an optional, size-capped setting.

**"Terminal type and cost are in there somewhere."** Neither local nor remote session endpoints return host and device metadata such as terminal type or workspace paths, or token usage and cost. OpenTelemetry logging carries both kinds of data, and the Claude Enterprise Analytics API is another place to get usage and cost.

**"I can list one person's sessions."** `GET /v1/compliance/apps/sessions/local` differs from the remote list in having no user or organization filter. It returns metadata, without transcript content, for every linked organization your key can read, and you narrow it by time.

**"If it isn't listed yet, it was lost."** New sessions and messages show up after a short processing delay, typically within minutes.